One million base input tokens plus one million output tokens costs $24, $30 or $90 on a Claude Opus model, depending on the version. The $24 total ($4 in, $20 out) applies to Claude Opus 5.5 and Claude Opus 5.6. The $30 total ($5 in, $25 out) covers Claude Opus 4.5, 4.6, 4.7, 4.8 and 5. The $90 total ($15 in, $75 out) belongs to Claude Opus 4 and Claude Opus 4.1, which are retired except on certain cloud platforms.